Fourteen cells per trial was the size of the recommended sweep grid as of early 2026, each cell being one model with one set of parameters. The total came from 6 cells for `claude-opus-4-7`, 6 for `claude-sonnet-4-6` and 2 for `claude-haiku-4-5`, the latest release of each family at that time. The dimensions crossed were thinking (off or adaptive) and effort (`low`, `medium`, `high`), and results were averaged over 3 repeats of an identical task set. This grid appears in `references/sweep.md` of the eval-audit-and-sweep skill in anthropics/cwc-workshops.